"Build, Ship and Secure your apps on Harness Platform" is the tagline of a plugin offered in the Claude marketplace. Three activities are named in that line: building apps, shipping them and securing them, all on the Harness Platform. The plugin that carries this tagline is called Harness, and its marketplace page is found at claude.com/marketplace/plugins/harness.